**We're rebranding, and our released Claude plugin needs a new title. I was going to edit `name` in `plugin.json` and ship it. Any problem?**

Yes, leave `name` alone. That field is the plugin's permanent identity: people install the plugin and refer to it by that value, so it should never change after release.

The field for a new label is `displayName`. Here are the two relevant fields of the manifest at `.claude-plugin/plugin.json` after a relabel:

```json
{
  "name": "expense-reports",
  "displayName": "Example Corp Expenses"
}
```

The plugin is still `expense-reports` to everyone who installs it, and only the label differs. For any plugin you haven't released yet, pick a `name` that's specific to your product, because you'll be keeping it.